Devon, a warehouse planner, asks about a delayed milestone and gets an answer drawn from chat and email alone. The dates he cares about live in his team's project tracker, which has not been hooked up, and he wonders how to bring it into the search.

In Anthropic's Enterprise Search plugin, every source is an MCP connection, the link through which Claude reaches a tool such as chat, email or a wiki. What Claude can search therefore depends on what has been connected. To widen the reach, Devon adds more sources in his MCP settings, in this case his project management tool, a category that covers tasks, issues, epics and milestones. The plugin's README states the rule directly: "The more sources you connect via MCP, the more complete your search results."